**If Claude generates an image through code execution and I pull it down, does the file carry any kind of provenance marking?**

On the Claude API, yes, for supported media. When Claude produces a supported image, video or audio file with the code execution tool, that file carries signed C2PA Content Credentials when you download it through the Files API. Files created by skills are included in this too.

Note the conditions: the file has to be a supported image, video or audio file, it has to be something Claude produced with code execution (or a skill), and the behavior is stated for the Claude API. Your own uploads don't come into it, since the Files API doesn't allow downloading those at all.